**Debugging something odd: Claude's summary of my "contract" says almost nothing. My Ruby code builds the location with string interpolation and hands it to the upload call. What went wrong?**

Interpolation produces a plain `String`, and `client.files.upload` in the Anthropic Ruby SDK treats a plain `String` as the file's contents. It never opens it as a path, so what the Claude Files API stored was the text of the path itself. Mark the value as a location on disk by wrapping it in a `Pathname`:

```ruby
require "pathname"

file = client.files.upload(
  file: Anthropic::FilePart.new(Pathname("contracts/#{name}.pdf"), content_type: "application/pdf")
)
```

Upload again and use the new file's `id`. The Files API is out of beta, so on SDK 1.64.0 or later this call needs no beta header.